**A colleague told me every field in an MCP elicitation schema now has to include a default. Do I need to go back and add them everywhere?**

No, your colleague has it wrong as far as SEP-1034 goes. That Model Context Protocol proposal, created on 2025-07-22, looked at making defaults mandatory and rejected the idea, since required defaults would break existing implementations. In the accepted design, `default` is optional in the schemas that describe the fields of an elicitation, the request through which a tool asks a user for input. The TypeScript definitions mark it with a question mark:

```typescript
default?: string; // StringSchema, EnumSchema
default?: number; // NumberSchema
```

When you do supply one, it must match the schema type, and an enum default must be one of the enum values. Check the current MCP specification for any changes made after finalization.